The Rotate Tunnel Token endpoint of the Claude API's Tunnels API, `POST /v1/tunnels/{tunnel_id}/rotate_token`, returns a new connector token for the tunnel. Any connector restarted after that call must use the new value, because rotation invalidates the old token for new connections. Connections that were already established at rotation time are not severed. The Tunnels API is in research preview, may change without a deprecation period, and requires the `anthropic-beta: mcp-tunnels-2026-06-22` header.